`close-packet-[YYYY-MM].xlsx` is the workbook that the month-end-prep skill in Anthropic's Small Business plugin exports when a month is closed. It has three standard sheets. `P&L` holds the ledger's profit and loss data, formatted. `Reconciliation` places matched and flagged transactions side by side. `Action Items` lists outstanding flags, such as uncategorized items and missing receipts. A fourth sheet, `Payroll`, is included only when a payroll connector is connected; it shows the payroll totals from Step 5a next to the ledger's payroll expense, with the delta between them.